In its first step, the weekly-brief command of the partner-built Common Room plugin (in Anthropic's knowledge-work-plugins repository) tells Claude to use the calendar connector, written `~~calendar` in the command, to retrieve all external customer-facing meetings in the date range. That range is the next 7 days unless the user specifies another. Claude is told to filter out internal meetings and to focus on calls with customers, prospects or partners.